Claude Ship, Anthropic's product for automating pull requests, is available in beta to customers on the Claude Team and Claude Enterprise plans who use GitHub. Three kinds of organization are excluded: those with Zero Data Retention, those with the HIPAA configuration, and those with customer-managed encryption keys. An organization with any of these setups cannot use Claude Ship.